Regulatory terms that a trial protocol may shorten include Investigational Device Exemption (IDE), Investigational New Drug (IND), Premarket Approval (PMA), Instructions for Use (IFU) and Code of Federal Regulations (CFR). Others are Good Clinical Practice (GCP), International Council for Harmonisation (ICH), Institutional Review Board (IRB), Informed Consent Form (ICF) and the Health Insurance Portability and Accountability Act (HIPAA). All ten appear among the sample entries for Section 10.14 Abbreviations in Step 4 of the clinical-trial-protocol skill, which Anthropic publishes in its anthropics/healthcare GitHub repository.